**Audit, certification, and DPA details for a connector security review**

An administrator reviewing Claude's Microsoft 365 connector can note three items about Anthropic, which hosts the integration. The first is an audit performed every year, SOC 2 Type II. The second is that Anthropic is ISO 27001 certified. The third is tied to the Claude plan: Team and Enterprise are the plans on which a DPA is available.